A recruiting coordinator plans to generate 140 interview calls in one afternoon, all under her own Zoom account, and then adjust the times on some of them. The developer automating the job asks whether Zoom will accept that many.

Not in a single day. According to the meeting lifecycle example in the Zoom plugin, published in Anthropic's knowledge-work-plugins repository, meeting and webinar create/update operations are limited to 100 per day per user. The cap covers updates as well as creations, so her later time changes fall under it too. It resets at 00:00 UTC, so the day that matters is the UTC day rather than the office's local one.

The developer therefore splits the batch, keeping the coordinator's create and update operations to 100 or fewer before 00:00 UTC and running the remainder after the reset.